A marketing agency on Claude Enterprise is building a cleanup tool. When a campaign ends, the tool should save the related claude.ai conversations and uploads, then remove them. The developer has an Admin API key that already reads activity events and plans to reuse it.

The Claude Compliance API covers both halves of the job. It can read chat content, files, and project attachments, and it can delete chats, files, and projects on demand. These operations require a Compliance Access Key carrying the relevant scope, so the Admin API key isn't the right credential, even though both key types support the Activity Feed of events.

The developer creates a Compliance Access Key, sends it in `x-api-key` to `https://api.anthropic.com`, and includes `anthropic-version`, for example `2026-10-21`. These content endpoints serve Claude Enterprise data only.